**Q: I'm new to Zoom development and want my little app to send text messages and the occasional fax. Which permission should I be looking at?**

Look at the classic OAuth scope `phone:write`. A scope is a named permission associated with a set of APIs. According to the classic scopes reference in the Zoom plugin for Claude (in `anthropics/knowledge-work-plugins`, at `partner-built/zoom-plugin/skills/oauth/references/classic-scopes.md`), `phone:write` is associated with three messaging and fax APIs: "Post SMS message", "Send fax" and "Upload fax file". The first covers your text messages, and the other two cover faxing. The reference describes the scope as "View and manage your phone information".